**What a `file_id` reference costs in the Messages API**

A `file_id` in a Messages request stands in for a file stored with the Files API, so the content doesn't have to be uploaded again. The reference is not a way around billing. File content used in the Messages request is priced as input tokens. The earlier upload that produced the `file_id` was free, because Files API operations carry no charge.